**Assembling the test address from three pieces**

An end-to-end check of a Helm-deployed MCP tunnel, a Claude Platform research preview, runs from Anthropic's side through a Managed Agent session or a Messages API request. Three pieces make up the address: a key from `gateway.config.routes`, the tunnel domain, and the path the upstream MCP server serves at. The sample server, routed as `echo` and serving at `/mcp`, yields `https://echo.<your-tunnel-domain>/mcp`. Written generally, the URL is `https://<route>.<your-tunnel-domain>/<path>`.